Marketing tasks that go the same way every time, such as a performance report, can have their steps written down for Claude, and those written steps are called a skill. To get a whole set of marketing skills in one move, add the Marketing plugin. From then on, typing a slash and a skill name, for example `/performance-report`, runs that skill in any Claude chat. Teams with their own way of working can customize the plugin to match it.